# How to Run the Complete QC Pipeline in single-cell-rna-qc

These steps cover `scripts/qc_analysis.py`, the complete quality control (QC) pipeline of the single-cell-rna-qc skill in Anthropic's Bio-Research plugin (GitHub repository anthropics/knowledge-work-plugins).

**1. Check the dependencies.** The script needs anndata, scanpy, scipy, matplotlib, seaborn and numpy.

**2. Pass it the data file.** The skill accepts AnnData `.h5ad` files from scanpy/Python workflows and `.h5` files produced by 10X Genomics Cell Ranger. The script detects the format automatically.

```bash
python3 scripts/qc_analysis.py input.h5ad
# or for 10X Genomics .h5 files:
python3 scripts/qc_analysis.py raw_feature_bc_matrix.h5
```

**3. Adjust parameters if needed.** Running with `--help` prints the current defaults.

| Parameter | What it sets |
|---|---|
| `--output-dir` | Output directory |
| `--mad-counts`, `--mad-genes`, `--mad-mt` | MAD outlier thresholds for counts, genes and MT% (mitochondrial percentage) |
| `--mt-threshold` | Hard mitochondrial % cutoff |
| `--min-cells` | Gene filtering threshold |
| `--mt-pattern`, `--ribo-pattern`, `--hb-pattern` | Gene name patterns for different species |

**4. Collect the results.** Files are written to `<input_basename>_qc_results/` unless `--output-dir` names another location. There are five of them:

- `qc_metrics_before_filtering.png` shows the data before filtering.
- `qc_filtering_thresholds.png` overlays the MAD-based thresholds.
- `qc_metrics_after_filtering.png` shows quality metrics after filtering.
- `<input_basename>_filtered.h5ad` is the clean dataset for downstream analysis.
- `<input_basename>_with_qc.h5ad` is the original data with its QC annotations preserved.

**5. Hand the files over one by one.** When Claude copies outputs for a user to access, the skill directs it to copy each file individually, not the whole directory, so that the user can preview them directly.